Email search in Claude's Microsoft 365 connector covers each user's primary mailbox, including its Archive folder, along with any shared mailboxes that the user can access. It doesn't cover the separate Online Archive mailbox, also called the In-Place Archive. Messages that a retention policy has moved to that mailbox won't appear in results.